**Intake form, with guidance: connecting an MCP server to Claude**

Fill in one form per Model Context Protocol (MCP) server. The answers show whether you need an MCP tunnel, which is Claude's path to a server inside a private network.

**Field 1. Can the server be reached from the internet today?**
Answer this before anything else. A "yes" means that no tunnel should be set up, and the server is connected directly. For people working in claude.ai, that means adding it as a custom connector. Stop here if you answered yes.

**Field 2. Could the server be given a public endpoint?**
A "no" points to an MCP tunnel. The typical entry is a private MCP server in front of an internal knowledge base that you want Claude to search.

**Field 3. Can the network accept inbound traffic from Anthropic's IP addresses?**
A "no" here also points to a tunnel. MCP tunnels let Claude use a server inside a network that can't admit that traffic.

**Field 4. Where will the server be used?**
Tick Claude Platform (where MCP tunnels are in research preview), Claude Enterprise, or both. A tunnel is set up for the product in which the server is used. Ticking both boxes means obtaining access twice and setting up two tunnels, one per product.

**Sample entry**

- Server: engineering wiki search
- Field 1: no
- Field 2: no
- Field 3: no
- Field 4: both
- Outcome: one MCP tunnel for Claude Platform and a second for Claude Enterprise, with access obtained for each.